The cleanup results in Anthropic's async tool loop tutorial for the Claude Messages API are the `tool_result` blocks written to `messages` after the loop stops: unsent final results, and `failed` results for calls that were stopped. No API request carries them, and the tutorial program exits and throws `messages` away. They become useful when an application stores the conversation and sends it again later. Such an application saves `messages` immediately after the calls are ended, and does so even when the loop failed.